A research assistant is tired of sheets where one cell shows four decimals, the next shows none and the columns are all different widths. For comparable company analysis spreadsheets, the comps-analysis skill in Anthropic's anthropics/financial-services repository suggests that Claude apply consistent conventions:

- Percentages carry one decimal (12.3%), and so do margins shown as percentages (68.7%).
- Multiples carry one decimal (13.5x).
- Dollar amounts have no decimals and use a thousands separator (69,632).
- Cells have no borders, for a clean, minimal appearance.
- All metrics are center-aligned so the sheet looks uniform.
- Column widths are even and row heights are consistent, which the skill says creates a clean, professional grid.

None of this is binding. When the user supplies a template file or specifies different formatting, the skill tells Claude to use that instead.